**Sessions and continuity in Claude for Excel**

A modeling conversation can run long, pause, and move between applications. Claude for Excel, the Excel add-in available on Pro, Max, Team, and Enterprise plans, has a defined behavior for each of these cases.

Length is handled by *auto-compaction*. Longer conversations are automatically compacted into new conversations, which keeps the session from running out of context. The add-in does this for you.

Compaction concerns context, and usage is a separate matter. Your work in Claude for Excel is associated with your existing Claude account, and the same usage limits apply to it.

Returning to a file is the second case. Suppose you discussed a budget workbook with Claude on Monday and open the Claude pane in the same workbook on Tuesday. The pane brings back your most recent conversation from that workbook and displays a notice that it has done so. To begin with a clean slate, select New chat. The behavior changes if you duplicated the file, renamed it, or placed it in a different folder. There the pane offers the earlier conversation without opening it, and you select Continue to reopen it.

The third case is movement between applications. Context is shared among Claude for Excel and Claude for PowerPoint, Word, and Outlook. A single conversation can span the workbook you have open along with your presentation, your document, and your inbox, so a discussion about the budget does not have to stay inside Excel.